**Status line program failures in Claude Desktop on 3P**

The status line program is the program an organization installs so that Claude Desktop on third-party (3P) can show a line of custom text above the message box. Three outcomes make the line disappear: the program exits with a code other than 0, it prints nothing, or it takes longer than 10 seconds. The user sees no error in any of these cases. The next successful run brings the line back.